**I've been starting Managed Agents sessions in Java with just the agent ID. Can I name a particular version of the agent too?**

You can. The `.agent(...)` method on `SessionCreateParams.builder()` accepts either the plain ID or a typed `BetaManagedAgentsAgentParams` object. The typed form has both `id` and `version`, so the session references one specific version of the Claude Managed Agents agent.

```java
var session = client.beta().sessions().create(SessionCreateParams.builder()
    .agent(BetaManagedAgentsAgentParams.builder()
        .id(agent.id())
        .version(agent.version())
        .build())
    .environmentId(environment.id())
    .asyncTools(BetaManagedAgentsSessionAsyncToolsEnabledParams.builder().build())
    .build());
```

In this Anthropic Java SDK example, `agent` is the result of an earlier `client.beta().agents().create(...)`, which exposes `id()` and `version()`. The remaining builder calls, `environmentId` and `asyncTools`, sit beside it in the same beta session request.